**Q: Something odd is happening. Geometry I never asked for keeps appearing in Fusion, and even my read-only calls now fail with "cannot modify." Can I patch my script to clear this?**

No script change will fix it. The CAD adapter reference in the Claude for Manufacturing plugin describes this behavior: the Fusion add-in can retain an earlier script and append it to every later call until Fusion restarts. The two symptoms it names are the ones you see, namely geometry nobody asked for on a write, and read-only calls failing with "cannot modify." Because there is no fix from the script side, the reference tells Claude to stop and ask the user to restart Fusion.